Context editing suits long-running agents on the Claude API whose earlier tool outputs have stopped being relevant. As turns accumulate, this beta feature (`context-management-2025-06-27`) clears stale tool results and thinking blocks from the transcript. The transcript stays lean, and the structure of the conversation survives. Cleared content is removed rather than replaced. Claude Opus 5.6 and Claude Sonnet 5.6 receive no warning ahead of tool results being cleared, so test that they save what they need to memory in time, or name the tool in `exclude_tools`.